**Q: Our guidelines are done in the Brand Voice plugin. How do I get an on-brand draft out of it?**

Use the Brand Voice Enforcement command and put the content request right after it:

```
/brand-voice:enforce-voice Write a LinkedIn post announcing our new feature
/brand-voice:enforce-voice Draft a cold email to a VP of Sales at a mid-market SaaS company
```

In Tribe AI's Brand Voice plugin for Claude Cowork, `/brand-voice:enforce-voice` writes the content against the brand guidelines from the start. The README lists sales emails, proposals, marketing pages and press releases as kinds of AI-generated content it covers. It also says that tone drift and positioning gaps get caught before they reach a prospect or investor.